Color as the primary information system, with small sans-serif labels and the feel of Josef Albers' interaction meeting data visualization, defines the example aesthetic called "Chromatic Language". Monumental form and bold geometry, where Polish poster energy meets Le Corbusier through Brutalist spatial divisions, sculptural typography and massive color blocks, define the one called "Concrete Poetry". Both are sample design philosophies that Anthropic's canvas-design skill, in the anthropics/skills GitHub repository, shows to Claude.